**Disable Login Prompt** (`claudeCode.disableLoginPrompt`) is a setting of the Claude Code extension for VS Code that turns off the sign-in screen when its box is checked. Checking it is the first of three steps for connecting the extension to Amazon Bedrock, Google Cloud's Agent Platform, or Microsoft Foundry instead of Anthropic's API, which Claude Code connects to directly by default. Next, set up the provider by following its guide, and then save the provider's environment variables.